**Q: I'm new to this and hoping to get AI drafts that sound like me. Did the emails from Jared Sires's tool sound like him straight away?**

No, it took a lot of prompt revision. When Sires was building CLAFTS (Claude Drafts), his Gmail drafting tool at Anthropic, he found that Claude's out-of-the-box writing tended to be longer and heavier on hedging phrases. Anthropic's June 5, 2026 article reports this as his experience and does not name the Claude model version involved. He reworked the system prompt until the drafts matched his own writing style. "I've probably gone through hundreds of iterations with CLAFTS in the system prompt to generate different pieces of writing for me," he said.